**`stop_reason` first, `fallback_message` second**

`stop_reason` is the first thing to inspect on a Claude API message thread (beta) that sends `fallbacks` for server-side fallback. The values `"refusal"` and `"schema_enforcement_failed"` each call for their own recovery. For any other value, look in `usage.iterations` for a `fallback_message` entry, which marks a reply from a fallback model; without one, continue the thread normally. When you have to rebuild with a new create request, run its response through the same sequence, and adopt its `id` as the thread to continue only if no `fallback_message` entry is present.